Because Claude Managed Agents webhook payloads are thin, carrying only an event type and resource IDs, the notification alone does not describe the resource's current state. The receiving server first works out what happened by branching on `data.type`. It then retrieves the resource with the ID field named for it, `data.session_id` in the case of a session, which in the Python SDK means calling the beta method `client.beta.sessions.retrieve(data.session_id)`. Finally it answers with any 2xx status so the delivery counts as acknowledged. Switch, fetch, return 2xx: that sequence is the handling pattern.